**We exported Access Transparency events months ago, and `axt-verify events FILE` says they all verify. So the Activity Feed still shows them unchanged, right?**

That result proves something different. `events FILE` shows, at any later date, that your exported copies (or an auditor's sample) are still committed in the transparency log under the current checkpoint. It never re-reads the Activity Feed, so it cannot reveal that an older event was removed from the feed or rewritten there.

To detect that, export the same range from the Activity Feed again and compare it with the copies you kept. The re-export can itself be checked with `axt-verify events FILE`. The transparency log is a beta feature of Access Transparency.